Hard-coded throughput ceilings sit in a config file for a radio station's playlist-commentary generator, and nobody remembers who typed them. The Python developer wants to read the real figures, once for the whole company and once for the workspace that runs the on-air service.

The Admin API reports rate limits at both levels:

```python
# Whole organization: GET /v1/organizations/rate_limits
client.beta.organization.rate_limits.list(model=..., group_type=...)

# One workspace: GET /v1/organizations/workspaces/{id}/rate_limits
client.beta.organization.workspaces.rate_limits.list(workspace_id)
```

The organization call takes `model` and `group_type`, and the workspace call takes the workspace's ID. Both lists are paginated, and the Python iterator fetches further pages automatically. On API version `2026-10-21`, the responses no longer contain a `group_type` field and raise no error about it, so the code reads `group.type`. The `group_type` query parameter is unchanged. These methods require an SDK release from August 26, 2026 or later.